**What's inside `config` for a cloud environment when the Claude API returns it from an archive call?**

In the example response of the beta Archive Environment endpoint (`POST /v1/environments/{environment_id}/archive`), a cloud environment's `config` has three members: `"type": "cloud"`, a `networking` object and a `packages` object.

```json
{
  "networking": {
    "allow_mcp_servers": false,
    "allow_package_managers": true,
    "allowed_hosts": ["api.example.com"],
    "type": "limited"
  },
  "packages": {
    "apt": [],
    "cargo": [],
    "gem": [],
    "go": [],
    "npm": [],
    "pip": ["pandas", "numpy"],
    "type": "packages"
  },
  "type": "cloud"
}
```

`networking` is of type `"limited"` here and contains `allow_mcp_servers`, `allow_package_managers` and `allowed_hosts`. `packages` is of type `"packages"` and has a list for each of `apt`, `cargo`, `gem`, `go`, `npm` and `pip`; only `pip` is filled in this sample.